`tool_execution_failed` is the body of the diagnostic log record that Claude for M365 sends to a custom OpenTelemetry collector when a tool call fails in the main conversation. It illustrates how bodies work for all of these records, which the add-ins for Excel, PowerPoint, Word, and Outlook send on logging a warning or an error: the body is a fixed message from the add-in's code. Text from the conversation, the document, or an error message is not used as the body.